Priya maintains an internal admin tool. One screen shows a list of sessions that are not the cloud-hosted kind, and she wants a click on any row to load that single entry instead of fetching the whole list again.

The Claude Compliance API has a call for exactly one local session, titled "Retrieve a local session". The session's identifier goes in the path:

```
GET /v1/compliance/apps/sessions/local/{local_session_id}
```

Priya substitutes the ID of the row that was clicked for `{local_session_id}`. The neighbouring routes do different jobs. `GET /v1/compliance/apps/sessions/local` lists local sessions across the organizations the key may read, and adding `/messages` to the single-session path reads that session's transcript. For her click handler, the path that ends at the ID is the right one.